"User-level access only" is one of the current limitations of Claude's Microsoft 365 connector, the Anthropic-hosted integration for Outlook, SharePoint, OneDrive and Teams. The connector reaches Microsoft 365 through user-delegated permissions, so access belongs to a signed-in user. Access with service principal authentication is not supported.